**Resizing a custom Claude for Android widget**

A custom Claude for Android widget, which Claude makes in a chat for the home screen (beta on the Pro, Max, and Ultra plans), is resized by touching and holding it, then dragging its edges. Its text grows with the device's font size where there is room. When the text is still too small, the user can ask Claude for larger text or use a larger widget size.